**Our team scripts in TypeScript, Go and the terminal. How do we get at Claude Enterprise spend limits from each, and do we manage paging ourselves?**

The Spend Limits API sits under the beta organization namespace:

- Python: `client.beta.organization.spend_limits`
- TypeScript: `client.beta.organization.spendLimits`
- Go and C#: `client.Beta.Organization.SpendLimits`
- `ant` CLI: `ant beta:organization:spend-limits`

Paging is handled for you. As you go through results, the SDKs and the CLI fetch further pages, which means `limit` controls the size of each page and does not cap the total number of results. They also attach the `anthropic-version` header, so you don't set it by hand. You still need a Claude Enterprise organization and an Enterprise Admin API key with the right scopes.